# How to collect Purview label GUIDs for Claude for Office access rules

The Claude for Office add-in's `access_policies` setting, a list of allow and deny statements, can match documents by their Microsoft Purview sensitivity label. Statements match on the label's GUID, using the identifier type `mip_label_guid`, because a GUID stays the same when a label is renamed and across locales. If every rule you plan matches on a file path, you can skip this task.

**1. Install the module.** The Purview compliance PowerShell module is installed once with `Install-Module ExchangeOnlineManagement`. It uses Microsoft's first-party sign-in, so you do not have to create an app registration.

**2. Connect and list the labels.** Substitute your own admin account:

```powershell
# One-time: Install-Module ExchangeOnlineManagement
Connect-IPPSSession -UserPrincipalName admin@theirtenant.com
Get-Label | Sort-Object Priority | Format-Table Priority, DisplayName, Name, Guid, ParentId
```

**3. Record three columns.** For each label that matters to your rules, note these values:

- `Guid`, which is the value a statement matches.
- `DisplayName`, the label's display name.
- `ParentId`, which marks the label as a sublabel when it is not empty.

**If PowerShell is unavailable.** Two other routes expose the same GUIDs. Open a label for editing in the Purview compliance portal and read the GUID from the URL, or run this request in Microsoft Graph Explorer:

```
GET /security/informationProtection/sensitivityLabels
```

Each GUID then replaces the placeholder in an identifier of this shape:

```json
{ "type": "mip_label_guid", "equals": "<guid>" }
```